`betaAutoResumeMiddleware` is exported from `@anthropic-ai/sdk`, the Anthropic TypeScript SDK package. It resumes turns that stop early so that one call returns the whole turn. Enable it by putting an instance in the client's `middleware` array:

```ts
import Anthropic, { betaAutoResumeMiddleware } from '@anthropic-ai/sdk';

const client = new Anthropic({ middleware: [betaAutoResumeMiddleware({ maxResumes: 3 })] });
```

Add the instance to `middleware` directly. Wrapping it in another middleware has two effects: message threads (beta conversations kept on the server) do not resume, and tool runners ignore its limits.